Luis, who manages a neighborhood bakery, asked Claude to forward a flour invoice from his Google inbox to his accountant. A request for approval has appeared, and he hesitates, worried that agreeing now will let Claude forward anything from then on.

When Claude asks to make a change through the Gmail connector, **Allow once** is the narrow answer. Luis reads the request and selects **Allow once** to approve that change only. Claude asks again next time.

Other choices last longer. Selecting **Always allow** for a tool under the connector's **Tool permissions** lets Claude use it without asking until **Needs approval** is selected again. In a scheduled task, **Allow for all scheduled runs** lets later runs use that tool without asking. For a single invoice, Luis needs neither of those.